Priya investigates fraud for a ticket resale site. She needs to open a file on a suspicious seller, find older files and report numbers to her director. Investigations in Didit run across cases, among other things, and the Didit plugin in the Claude marketplace lists six case tools for the Didit MCP server, which connects Claude to Didit's identity and fraud tools:

```
didit_case_create
didit_case_get
didit_case_list
didit_case_manage
didit_case_search
didit_case_statistics
```

All six share the `didit_case_` prefix, and each name ends in its job: create, get, list, manage, search and statistics. Going by the names, Priya's new file matches `didit_case_create`, her hunt for older ones matches `didit_case_search`, and the director's numbers match `didit_case_statistics`.